**`source` fields: base64 versus file**

The `source` object of a Messages API `document` block takes a different shape for each way of supplying a PDF. A base64 source has three fields, and a Files API source has two:

```python
base64_source = {
    "type": "base64",
    "media_type": "application/pdf",
    "data": pdf_data,  # the base64-encoded string
}
file_source = {"type": "file", "file_id": file_upload.id}
```

Here `file_upload` is the object returned by a Files API upload in the Python SDK. Amazon Bedrock and Google-managed Claude Models on Google Cloud accept base64 sources only, and Microsoft Foundry needs a Hosted on Anthropic deployment for `file_id` sources.